**A cheat sheet for three kinds of breakage**

Whenever their test setup misbehaves, the three people building a veterinary appointment assistant paste whatever output they find into team chat. Their lead wants a short note that says where to look for each symptom.

The Docker Compose stack of self-hosted Claude Managed Agents, intended for development, has a separate log for each kind of failure:

```bash
docker compose logs migrate
docker compose logs -f cma-server
docker compose logs sandbox
```

Read `migrate` when the server never comes up. It is the one-time container that creates the database tables. Follow `cma-server`, the server's log, when the readiness check stays `degraded`, when every turn fails, or when the `database` check in a `not_ready` answer has failed. Open `sandbox` for the workers, which run sessions' sandbox containers, when the agent replies but its tool call never finishes.